Timestamps and a log file are added to `print()` output in only one part of Anthropic's archived Long-Horizon Coding Agent Demo: the agent session loop, through the wrapped `print()` in `claude_code.py`. Calls to `print()` in `bedrock_entrypoint.py` get neither, since the wrapping does not extend there. The wrapper responsible is `LoggingManager`, which is found in `src/logging_utils.py`.